Knowing a class name is half the job for a freelancer who maintains Claude API integrations for three clients: a pottery studio's Ruby site, a dentist's PHP booking page and a courier's Java service. Each time, she also has to remember what goes in front of the name.

The Anthropic SDKs place their exception classes here:

- Python: `anthropic.*`
- TypeScript: `Anthropic.*`
- Java: `com.anthropic.errors.*`
- Ruby: `Anthropic::Errors::*`
- PHP: `Anthropic\Core\Exceptions\*`

Ruby and PHP keep the classes in a dedicated errors namespace, so the top-level habit from Python and TypeScript does not carry over. A bare `Anthropic::RateLimitError` is wrong in Ruby. The correct forms for a 429 are `Anthropic::Errors::RateLimitError` in Ruby and `Anthropic\Core\Exceptions\RateLimitException` in PHP.

```ruby
begin
  # call the Claude API
rescue Anthropic::Errors::RateLimitError => e
  # back off and retry
end
```